**Q: Does prompt caching do anything for resumed turns, or is everything re-billed as plain input?**

Prompt caching applies. With Resumable Messages (beta, header `resumption-2026-10-08`), complete blocks up to a cache breakpoint, the point that marks how far the prompt is cached, count as cache writes or cache reads. The incomplete block, which was unfinished when the last request stopped, counts toward `input_tokens` instead.

A cache read on the resuming request isn't guaranteed. A 5-minute cache can expire while Claude is still producing a long response, and the request that resumes the turn then writes the prompt to the cache again. The price of a cache read differs by model, so check your model's rates when you estimate the cost.